**Reading the numbers: key figures in Anthropic's Garvan Institute Q&A**

Anthropic's customer Q&A "How the Garvan Institute is changing the way it does science with Claude" profiles the Garvan Institute of Medical Research. It presents Garvan as a leading Australian biomedical research institute with deep expertise in genomics, immunology and cancer. Four of its figures are explained below with their speakers and limits.

**What does "20+" count?**
It counts the software engineers and data scientists at Garvan who were actively using agentic development tools. The Q&A lists it separately from the institute-wide adoption of Claude, which extended across research, operations and administration.

**What does "about 40%" refer to?**
Professor Joseph Powell of Garvan gave this as the share of all disease genetic factors for which his team had identified the specific mechanisms of action at the level of individual cells. It measures mechanisms found, not treatments. Powell said marketed treatments address some of the mechanisms, while the vast majority have none.

**Who is "one in every 17 Australians"?**
Professor Daniel MacArthur of the Centre for Population Genomics said genetic disorders collectively affect about this share of the population, even though each is individually rare. His examples were muscular dystrophy and cystic fibrosis. Just one or two genetic changes cause each such disease, and diagnosis has to locate them among millions of DNA differences in a person's genome.

**What is meant by "over half"?**
MacArthur said over half of the families affected could not be given a clear answer about the responsible DNA change. Without one, access to family counselling and an understanding of the child's future become less likely, and access to targeted therapies or clinical trials becomes much less likely.